**Pointing a federation rule at a different issuer**

Moving an Anthropic federation rule to another federation issuer forces a replacement, in which the existing resource is destroyed and re-created, because no in-place update exists for that setting. Terraform refuses to replace the rule while `deletion_protection` is at its default of `true`, so that argument has to be set to `false` and applied first. The setting in question is `issuer_id`, the issuer's tagged ID, on the `anthropic_federation_rule` resource in the Anthropic Terraform provider (public beta).

```terraform
issuer_id = "fdis_01SDCCSbTxrXDpWc1phhtcfK"
```